A backend developer at a tutoring company builds on Claude Platform on AWS and keeps a user profile for each school that uses her product. One school now has to reach the Verification Portal, and she wants her server to produce the link for it.

The Create Enrollment URL endpoint in the beta User Profiles API does this. She sends a POST request with the school's profile ID in the path:

```
POST /v1/user_profiles/{user_profile_id}/enrollment_url
```

The call creates a link that sends that profile's end customer, here the school, to the Verification Portal from Claude Platform on AWS. She takes the `url` value from the response and passes it on.

The endpoint fits her case because of the platform she is on. A developer working on the Claude API would create an action URL instead of an enrollment URL.